An operations engineer at a tutoring company wants a nightly backend job that works only with the company's own Zoom account. A teammate is building a chatbot, and another has a device with no browser. They ask whether all three should sign in to Zoom the same way.

The OAuth 5-Minute Preflight Runbook in the partner-built Zoom plugin for Claude matches each Zoom OAuth flow to a use case:

- S2S, or server-to-server (`account_credentials`), is for backend automation on your own account.
- User OAuth (`authorization_code`) is for acting on behalf of users.
- Device flow is for browserless devices.
- Client credentials are for chatbot-only scenarios.

The nightly job therefore uses `account_credentials`, a chatbot-only project uses client credentials, and the device uses device flow. The runbook makes this its first check and warns that a wrong flow choice causes scope and token errors later.